Developers on the Claude API, on Claude Platform on AWS, or on Claude Models on Google Cloud (Anthropic managed) can all use Claude Managed Agents, and on all three the availability is beta. Because of that status, the feature is tied to a dated beta header. The value to use is `managed-agents-2026-04-01`.